For a course assignment, a business school student must break down exactly what jobs an AI model does inside a real financial support product. She needs a clear list rather than a general description.

Anthropic's case study on Gradient Labs names four capabilities for which the company uses Claude:

- **Intent classification and reasoning:** Claude analyzes customer queries and determines the appropriate response path using Gradient Labs' knowledge graph.
- **Standard operating procedure execution:** Claude follows complex multi-step processes required in financial services, determining next steps and using relevant tools.
- **Response generation:** Claude creates natural, human-like responses that keep the quality and tone required for regulated financial institutions.
- **Knowledge graph integration:** Claude understands queries within the context of the company's comprehensive knowledge base to give accurate, contextual responses.

Gradient Labs builds this platform to automate customer support for financial institutions.